A travel-planning assistant vendor attached a storage bucket to a workspace and fired a request seconds later. The call to Claude failed with a 503 error, and the on-call developer began to roll back the change.

On Claude Platform, Messages API requests can return the 503 error `storage_not_ready` after a workspace gets an Enterprise Frontier Safeguards (EFS) bucket. The fix is to try the request again in a minute.

The developer's rollout script can handle this by treating `storage_not_ready` after a bucket attachment as a signal to wait a minute and resend. The order of the launch matters as well. The vendor, which offers EFS to its customers, should verify the setup before sending real traffic, so travelers' live requests move to the workspace only after that verification.